Getting agents to clone from and push to GitHub or another provider begins in the settings file of your self-hosted Claude Managed Agents server, where you name the host and the branches open to pushes. Two conditional tasks follow: handling a hostname that resolves to a private address, and trusting a private certificate authority when the host uses one. Applying the change finishes the work of allowing a Git host. Since allowed branches can be force pushed, the important ones must be protected on the Git host.